**Session thread streams and `event_deltas[]`**

A session thread stream is the event stream belonging to a single thread of a multiagent session in Claude Managed Agents (beta). Every session thread has one. It accepts the `event_deltas[]` query parameter, which opts a connection in to live previews, exactly as the session-level stream does. The values are also identical: `agent.message` and `agent.thinking`, with the parameter repeated once per event type. The endpoint is `GET /v1/sessions/{session_id}/threads/{thread_id}/stream`.